A regulatory affairs lead at a drug developer spends her weeks on documents and never touches an experiment. She asks whether any organizations in her field use Anthropic's AI for work like hers, because her manager wants named examples.

Anthropic's Claude Science product guide names three: Novo Nordisk, the Garvan Institute, and Benchling. According to the guide, life sciences organizations like these use the broader Claude product family for the document, regulatory, and enterprise work that surrounds the science. The family includes Claude Chat, Claude Cowork, Claude Code, Claude for Microsoft 365, the Claude Platform, and Claude Managed Agents.

In her note to her manager she should be exact about the claim. The guide's foreword ties those three organizations to the product family and to work surrounding the science, and the statement comes from Anthropic. Claude Science, the beta research application, sits inside that same family.